**Q: What goes to Anthropic when the self-hosted Agent Proxy for Claude Code redeems a token? Just the token?**

Token redemption can carry more than the token. The proxy redeems a session's token for its Anthropic token, one that the Anthropic API accepts directly, and two other items can go along on this path:

- **The request's path:** a redemption call can carry the path unredacted, though without its query string.
- **The runner's starting secret:** when a runner registers, the redemption carries the secret that the runner starts with.

A runner is the pod, VM, or container that takes a session. Its starting secret is the environment secret or, for an on-demand runner, the single-use secret that its `spawn-runner` hook receives.